On a worker that you start, file exchange in self-hosted Claude Managed Agents happens directly in the working directory, the directory where the agent keeps its files. The order is fixed. Put the input files there first, then send the message, and afterward read the outputs from the same directory. No API serves the working directory, so handling the files there is your task.